Denying an upload because of its Microsoft Purview sensitivity label, or allowing it for the same reason, calls for a different feature than looking the label up afterward. The lookup goes through the Compliance API, whose beta `purview_sensitivity_labels` field tells Claude Enterprise organizations which labels a file carried when it was uploaded. The allow-or-deny decision is made with label checks in Inference hooks.